Every time the checker in a catering company's contract tool rejects a draft, it exits with the single word "invalid". Claude, which fills in the contract PDFs, is left with no hint about what to correct.

The checker is a validation script inside an Agent Skill, a directory of instructions and executable helpers for Claude. In the plan-validate-execute pattern, such a script tests Claude's planned changes before they are applied, and its output is what Claude uses to repair the plan. Validation scripts should therefore be verbose, with error messages that are specific. A useful one looks like this:

```
Field 'signature_date' not found. Available fields: customer_name, order_total, signature_date_signed
```

The message names the field that failed and lists the fields that exist, so the near match `signature_date_signed` is in plain view. The developer should rewrite each failure case with similar detail.